**Our nightly housekeeping job prunes stale S3 objects. May it include the EFS bucket?**

*A workspace still writes there, but plenty under `slab-manifest/` and `media/` looks abandoned, and I like tidy buckets.*

Exclude it. In a customer-owned Amazon S3 bucket for Enterprise Frontier Safeguards (EFS, beta), leave the objects that Anthropic writes as they are. While a workspace uses the bucket, that covers the leftover objects under `slab/`, `slab-manifest/`, and `media/` too.

If you can't keep those leftovers, contact your Anthropic account team rather than pruning them yourself. The exception is when you're deleting the storage destination. In that case, you delete what remains under `slab/` and `media/` without a version ID, and only once a few days have passed since the last data's retention period ended.